Oluwaseun supports a data engineering group of sixty people on Claude Enterprise. Each team has set up its own hooks in Claude Code, and when something behaves oddly he spends an afternoon working out whose hook ran. He wants only the ones that administrators have signed off on to execute.

The Claude Code managed setting `allowManagedHooksOnly` does this. When it is `true`, only managed and admin-approved hooks run:

```json
{
  "allowManagedHooksOnly": true
}
```

It belongs in managed settings, the highest-priority tier, which user and project settings cannot override. An Owner or Primary Owner can deliver it from the claude.ai admin console as a server-managed setting, or IT can deploy it to devices as an endpoint-managed `managed-settings.json` file. The two channels do not merge: if server-managed settings deliver any keys, endpoint-managed settings are ignored entirely.